**Two developers, one terminal: wiring a prompt to a Claude Managed Agents session in Go**

Mira was pairing with Tomas on a command-line tool built on the Anthropic Go SDK. They already had a `client`, a `ctx` and a `session`.

"How do I get my text to the agent?" Tomas asked.

"A user message is an event," Mira said. "You pass it to `client.Beta.Sessions.Events.Send`. The nesting is deep, so wrap it in a closure."

```go
sendText := func(text string) error {
    _, err := client.Beta.Sessions.Events.Send(ctx, session.ID, anthropic.BetaSessionEventSendParams{
        Events: []anthropic.BetaManagedAgentsEventParamsUnion{{
            OfUserMessage: &anthropic.BetaManagedAgentsUserMessageEventParams{
                Content: []anthropic.BetaManagedAgentsUserMessageEventParamsContentUnion{{
                    OfText: &anthropic.BetaManagedAgentsTextBlockParam{Text: text},
                }},
            },
        }},
    })
    return err
}
```

She read it from the outside in: `Events` holds an `OfUserMessage`, whose `Content` holds an `OfText` block, whose `Text` is the string.

Tomas typed `sendText("Explain the build script")` as the first line of the turn. Mira stopped him. "Call `client.Beta.Sessions.Events.StreamEvents` before that. The stream hands you only what happens after it opens, so the message has to be sent second."

He moved the line down and asked where the answer would show up.

"On the stream, as `anthropic.BetaManagedAgentsAgentMessageEvent`. Take each event from `stream.Current()` into `current` and match the type."

```go
switch event := current.AsAny().(type) {
case anthropic.BetaManagedAgentsAgentMessageEvent:
    for _, block := range event.Content {
        fmt.Print(block.Text)
    }
}
```

"So the reply is a list of blocks?" Tomas asked.

"Yes. `event.Content` is what you range over, and each `block.Text` is a piece to print. Next we add the cases that end the loop."